**Briefing: The Exa connector in the Claude marketplace**

Exa is one of the connectors listed in the Claude marketplace on claude.com, at https://claude.com/marketplace/plugins/exa-connector. Under its name the listing carries a short description, "Web Search + Code Docs Search," and an "Add to Claude" link for adding the connector to Claude. The descriptive text refers to the product as Exa MCP.

*What it claims for the web.* The first half of the tagline, web search, is backed by two statements in the listing. One is that Exa MCP runs web searches in real time. The other is that it can extract content from any URL, meaning any web address. These are separate abilities: a search begins with something to look for, while extraction begins with an address that is already known. Both are the listing's own claims about the product.

*What it lists as tools.* Under the heading "Tools," the marketplace entry for Exa names exactly two:

- `web_search_exa`
- `get_code_context_exa`

Both identifiers are written in lowercase with underscores, and both end in `_exa`. The listing gives the names alone, without a separate description of either tool.

*Summary of the entry.* The name is Exa, the location is the Claude marketplace, the tagline is "Web Search + Code Docs Search," and the tool count is two.